Run it, ask someone, or leave it alone: those are the three ways a TypeScript client can treat a custom tool call in Claude Managed Agents, and the event that announces the call tells the client which applies. Logging the event shows the fields involved:

```typescript
for await (const event of stream) {
  if (event.type === "agent.custom_tool_use") {
    console.log(event.id, event.name, JSON.stringify(event.input));
    console.log(event.evaluated_permission); // allow, ask or deny
  }
}
```

`stream` comes from `client.beta.sessions.events.stream(session.id)`. A loop that you write yourself switches on the last field, `evaluated_permission`, of each `agent.custom_tool_use` event before executing anything.